**Keeping a terminal's credentials out of the server**

A base URL, API key, or auth token set in your shell can end up driving the model calls of a self-hosted Claude Managed Agents server, because Docker Compose forwards those values. Before the Compose commands that replace the server API key, run `unset ANTHROPIC_BASE_URL ANTHROPIC_API_KEY ANTHROPIC_AUTH_TOKEN`. Stacks with a custom project name need it exported as `COMPOSE_PROJECT_NAME`. Stacks with additional Compose files need all of them, `docker-compose.yml` and any `docker-compose.override.yml` included, named in one variable, as in `export COMPOSE_FILE=docker-compose.yml:docker-compose.egress.yml`.